**Every prompt variant I tried with Claude scores 0% on one eval case. Is it just really hard?**

Suspect the case first. A 0% pass rate across all variants more often points to a broken case than a hard one. Each case in an eval should ship with at least one gold answer, meaning a reference solution, that actually passes the grader. The spot-check is simple: feed that reference through the grader as if it were the model's output. If the reference fails, the defect lies in the case or its grading, and the zero says nothing about the model. If the case has no reference solution at all, add one and confirm that it passes.